HIPAA workloads on Claude Platform can use strict tool use, the `strict: true` setting that makes Claude's tool inputs follow a JSON Schema, but the feature fixes where protected health information (PHI) may appear. PHI is allowed only in message content, that is, prompts and responses, which HIPAA safeguards protect. A tool schema definition must never contain it.